Arjun finished a class full of handlers for small-group events in his telehealth-training app for Windows, yet none of its log lines ever print. He wrote the class but never connected it to the meeting.

A breakout room listener in the Zoom Windows Meeting SDK has to be registered with the breakout room controller. The breakout rooms guide in the partner-built Zoom plugin, in Anthropic's knowledge-work-plugins repository, does this in three moves: get the `IMeetingBOController*`, check that it is not null, and pass the listener to `SetEvent`.

```cpp
void SetupBreakoutRoomListener() {
    IMeetingBOController* boController = meetingService->GetMeetingBOController();
    if (!boController) {
        std::cerr << "[BO] ERROR: Failed to get BO controller" << std::endl;
        return;
    }

    BOControllerEventListener* boListener = new BOControllerEventListener();
    boController->SetEvent(boListener);
}
```

Here `BOControllerEventListener` is the guide's implementation of `IMeetingBOControllerEvent`, and Arjun would pass an instance of his own implementing class in its place.